While reviewing her agency's first week on Claude for Government, an organization owner named Elena finds early setup events with no person's name or email attached. She wonders whether her collector dropped a field.

Nothing was lost. In each event from the Claude for Government Compliance API, the read-only audit event feed, the `actor` object identifies who performed the action, and its `type` is one of two values. `user_actor` marks a person acting through the product or admin portal:

```json
"actor": {
  "type": "user_actor",
  "user_id": "usr_00000000-0000-0000-0000-000000000000",
  "email_address": "person@agency.example.com"
}
```

`anthropic_actor` marks an action performed by Anthropic personnel or systems on the organization's behalf, such as initial provisioning, and it includes no individual identity. Elena checks `actor.type` on the unnamed events, sees `anthropic_actor`, and labels them as Anthropic actions in her report.